Tomasz maintains three internal scripts at an engineering firm on a Claude Enterprise plan: one pulls conversation records, one feeds a usage dashboard, and one handles administrative chores. Hearing that chat and Cowork are merging, he drafts a ticket requesting a fresh set of credentials for all three.

The ticket isn't needed. The merged product is the new unified Claude experience, labeled Chat and Cowork unified in admin settings, and the three APIs behind his scripts accept the organization's existing access keys:

- The Compliance API covers conversations in the new unified Claude experience.
- The Analytics API covers analytics for the new unified Claude experience.
- The Admin API works with the existing keys too.

All three are found under Organization settings. For endpoint details, Tomasz can check the Compliance API documentation and the Analytics API documentation.